`tool_use_id` takes the `id` of the tool call that a hand-built result answers. With the beta tool runner in the Claude PHP SDK, those calls are the `\Anthropic\Beta\Messages\BetaToolUseBlock` entries in `$message->content`, found while iterating `foreach ($runner as $message)`. Each result array also sets `type` to `tool_result`, fills `content` by running the tool (`$searchDocuments` here) on `$block->input`, and adds an ephemeral `cache_control` to enable prompt caching. The collected results are then pushed with `pushMessages()`.

```php
foreach ($runner as $message) {
    $toolResults = [];
    foreach ($message->content as $block) {
        if ($block instanceof \Anthropic\Beta\Messages\BetaToolUseBlock) {
            $toolResults[] = [
                'type' => 'tool_result',
                'tool_use_id' => $block->id,
                'content' => $searchDocuments->run($block->input),
                'cache_control' => ['type' => 'ephemeral'],
            ];
        }
    }

    if ($toolResults !== []) {
        $runner->pushMessages(
            ['role' => 'assistant', 'content' => $message->content],
            ['role' => 'user', 'content' => $toolResults],
        );
    }
}
```